The monolithic handshake was an alternative that SEP-2575, the stateless proposal for the Model Context Protocol (MCP) created on 2025-06-18 and now Final, considered and rejected. It would have kept one handshake RPC and added more parameters and complex logic to support the stateless-first model. The proposal turned it down for two reasons. A single do-it-all RPC is difficult to implement, test and evolve, and it forces every client, even the simplest, to be aware of the protocol's most complex features.